**`block.type` as the switch between thinking and text**

`block.type` identifies what each entry of `response.content` holds in the Claude API TypeScript SDK. With thinking enabled, the array mixes two kinds of entry. A `thinking` block carries the model's reasoning in `block.thinking`, and a `text` block carries the answer in `block.text`. Testing the type first narrows the union so that the right property can be read. Here `response` is the result of `client.messages.create`:

```typescript
for (const block of response.content) {
  if (block.type === "thinking") {
    console.log("Thinking:", block.thinking);
  } else if (block.type === "text") {
    console.log("Response:", block.text);
  }
}
```